Claude Tag admin settings received two additions listed in Claude Code 2.1.334. A Connected apps section at the top shows the Slack connection, with a button to manage it. A "Copy settings to…" item in the menu on Slack workspace and channel pages shares the access bundles attached there with other workspaces and channels.